**Q: So The Machine plugin isn't only a connection, right? I think it also tells Claude when to use my Machine. What areas does that cover?**

That's right. According to its Claude marketplace listing, The Machine plugin connects Claude to your own Machine and also includes skills that say both when to use your Machine and how to use it. The listing names four areas: your to-dos, your promises, your people, and how you write.

In the listing's own words, the plugin comes "with skills that say when and how to use it: your to-dos, promises, people and how you write." The plugin is made by The Machine and is marked Anthropic verified.